**File guide: what lives in an MCP tunnel's `mcp-tunnel/` directory**

Two subdirectories, `config/` and `data/`, hold the files of a Docker Compose deployment of MCP tunnels on Claude Platform, a research preview feature. The `mcp-proxy` container sees both through read-only mounts:

```yaml
volumes:
  - ./config/mcp-proxy.yaml:/etc/mcp-gateway/config.yaml:ro
  - ./data:/data:ro
```

**`config/mcp-proxy.yaml`** configures the proxy. It sets `listen_addr: ":8080"`, `log_level: info`, `tunnel_domain`, `routes`, and a `tls` block pointing at `/data/tls.crt` (`cert_file`) and `/data/tls.key` (`key_file`). The reference file for the programmatic-access install has one more line, `shutdown_timeout: 30s`.

**`data/tunnel-domain` and `data/tunnel-token`** are outputs of the setup component, the container that provisions the tunnel in the programmatic-access install. The domain is needed when the proxy config is written, and the token when the stack starts:

```bash
export TUNNEL_DOMAIN=$(sudo cat data/tunnel-domain)
export TUNNEL_TOKEN=$(sudo cat data/tunnel-token)
docker compose up -d
```

**`data/tls.key` and `data/tls.crt`** are the server key and certificate. In the manual install you create them: an RSA 2048 key, a signing request whose subject is `/CN=${TUNNEL_DOMAIN}`, and a 90-day certificate signed by your own certificate authority (`data/ca.crt`, `data/ca.key`).

```bash
openssl x509 -req -in /tmp/server.csr \
  -CA data/ca.crt -CAkey data/ca.key -CAcreateserial \
  -out data/tls.crt -days 90 \
  -extfile data/tls.ext
chmod 644 data/tls.key
```

The `chmod` matters because the manually created key belongs to the host user while the proxy runs as non-root UID 65532. The container can open such a file on the bind mount only when the world-read bit is set.

**`data/tls.ext`** carries the server certificate's extensions in the manual install. They arrive through `-extfile` so that the signing command runs on OpenSSL 1.1.x; the alternative, `-copy_extensions`, exists only in OpenSSL 3.0 and later.